Looking up detail in a client's Ramp business from Claude, such as a bill with its approval chain or the GL (general ledger) accounts, relies on a group of read-only tools: `ramp_get_bill`, `ramp_get_bill_approvals`, `ramp_get_vendor`, `ramp_list_gl_accounts`, `ramp_list_accounting_fields`, `ramp_list_vendor_credits`, `ramp_search_bills`, `ramp_search_transactions`, `ramp_search_reimbursements` and `ramp_search_vendors`. All ten belong to NumbersGame Ramp, the Claude marketplace plugin for accounting firms, out of the 16 tools it lists.